`group_by[]=token_type` splits the Claude API spend reported by Anthropic's Usage and Cost Analytics API into kinds of token:

```
GET /v1/organizations/analytics/cost?group_by[]=model&group_by[]=token_type
```

Every `token_type` value in the result is also the name of a field in the response from `GET /v1/organizations/analytics/usage`. A cost row can be matched to its token count simply by looking up the field of that name. The same grouping shows how spend divides across the cache in dollar terms.